`/usage` is a command run at the Claude Code prompt. Under its **Session** heading it reports the current session's token usage: an estimated cost, API and wall durations, code changes, and a breakdown by model. An example of the output:

```text
Estimated cost:        $0.55
Total duration (API):  6m 20s
Total duration (wall): 6h 33m 10s
Total code changes:    0 lines added, 0 lines removed
Usage by model:
   claude-sonnet-4-6:  1.2k input, 5.3k output, 940.0k cache read, 50.0k cache write ($0.55)
```

Each model's row lists input, output, cache read and cache write tokens, followed by a dollar figure. The cost is an estimate, not authoritative billing.